An engineering director runs an order system on an outdated language version. It cannot go offline, and developers commit to it all day, so a separate upgraded copy would go stale quickly. Anthropic's article "How to prepare for AI-driven code modernization projects" (September 23, 2026) says the options depend on the modernization type. A transform (a cross-stack rewrite that keeps behavior fixed, such as COBOL → Java) and a reimagine (anchored in a behavioral spec) build the target alongside the existing system and cut over once complete. An uplift, a same-stack version bump such as C++11 → C++20, has a second option: modernizing in place on the live codebase while development continues. The authors call this the usual choice when the system cannot be down, or when the code changes so quickly that keeping a separate modernized copy current is difficult.